**A retry policy for Message Batch results**

Each request in a batch sent to Claude's Message Batches API ends with its own outcome. In the Anthropic Python SDK, `client.messages.batches.results(message_batch.id)` is iterated to read them. Every item has a `custom_id` that names the original request and a `result.result.type` that takes one of four values. The table gives the decision for each.

| `result.result.type` | Further check | Action |
|---|---|---|
| `"succeeded"` | None | Use the message |
| `"errored"` | Error `type` is `"invalid_request_error"` | Validation error: fix the request, then retry |
| `"errored"` | Any other error `type` | Server error: safe to retry |
| `"expired"` | None | Resubmit |
| `"canceled"` | None | Record it as canceled |

The error `type` sits two levels down, on the object at `result.result.error.error`. Separating the two kinds of error matters because only server errors can go back unchanged.

```python
resend, needs_fix = [], []

for result in client.messages.batches.results(message_batch.id):
    kind = result.result.type
    if kind == "expired":
        resend.append(result.custom_id)
    elif kind == "errored":
        if result.result.error.error.type == "invalid_request_error":
            needs_fix.append(result.custom_id)
        else:
            resend.append(result.custom_id)
```

The IDs in `resend` can be looked up in the application's own records and submitted as a follow-up batch. Those in `needs_fix` wait until someone has corrected the request. When retries from several large batches are merged, the follow-up batch has the same ceiling as any other: up to 100,000 requests or 256 MB.